**After a channel goes private**

A product manager, Aiko, switches her launch-planning Slack channel from public to private. Later she notices that Claude uses a draft naming convention from that channel while answering in an unrelated one, and the convention is not final yet.

When a channel switches between public and private, its Claude Tag channel notes, which hold what applies to that one channel, stay with it, and Claude keeps reading and adding to them there. Workspace notes are different, because Claude reads them in every channel in the workspace. Any workspace notes Claude saved from the channel while it was public stay in the workspace notes after the switch.

If those notes shouldn't stay shared, Aiko needs to ask an Owner to delete them from the workspace's memory files in Claude Tag admin settings, at https://claude.ai/admin-settings/claude-tag.